**No token file, no metadata endpoint: one extra network call**

Looking for a projected token file or a local metadata endpoint is the right first move when a workload federates to the Claude API from Kubernetes, AWS or Google Cloud, since those platforms supply the identity token in the runtime. The search finds nothing when the identity provider is Okta. Under Workload Identity Federation with Okta, obtaining the signed JWT is the workload's job, so it needs network access to Okta's `/v1/token` endpoint as well as to `api.anthropic.com`. The JWT that comes back is what the Anthropic SDK receives as its identity token.